**Q: I'd like to delegate API keys and Compliance API settings in our Claude Enterprise org. Which admin permission on a custom role does that?**

None of them. On Claude Enterprise plans, these areas sit outside custom role admin permissions and remain available only to Owners and Primary Owners:

- API key management
- Workspace settings
- Claude Console administration
- Compliance API settings
- Security-key administration
- Which capabilities are enabled at the organization level

Capabilities are Claude's built-in features, such as chat or web search, and their organization-level switches are governed separately from admin permissions. Granting areas like Billing, Privacy, or Identity & Access at "Can manage" won't open any of the items above.